**Giving a faster model access to a smarter one mid-generation**

A developer may want a faster model to handle a task while still being able to draw on a higher-intelligence model partway through generating. The Claude API supports this pairing: the faster model acts as executor and consults the stronger model as its advisor. Anthropic's infrastructure runs the tool behind this, and the application supplies no handler for it. The server tool that provides the capability is the advisor tool.